The owner of a fabrication business dislikes turning work away, and he asks why software would ever recommend declining to quote.

The `customer-inquiry-intake` skill in Anthropic's Claude for Manufacturing plugin answers this in its reference file `bid-no-bid.md`, which treats a defensible no-bid, a well-reasoned recommendation not to quote, as a win. Quoting is expensive and often takes hours of the most senior person in the department. In the file's words, "Quoting a job you will lose, or one you should not want, is pure cost."

It names four warning signs: the wrong material, a tolerance the plant has never held, a size outside the envelope, and an impossible date. Each marks a job that either does not get won, or gets won and then loses money. Declining returns those hours to the requests for quote (RFQs) that the plant can win.